A cleanup script for projects in claude.ai's new projects experience, where each project is one ongoing conversation coordinated by Claude, has four outcomes to branch on. Success arrives as 200, and the project no longer exists. A refusal by organization settings arrives as 403, and blocking sessions produce 409. A timeout, a 429, or any 5xx falls under partial deletes, where part of the work may be done and a retry may be needed unless `x-should-retry: false` is present. These are the responses of Delete project in the Compliance API, which only Claude Enterprise organizations can use.